Before approving a new tool, an engineering manager named Lucía asks a simple question: what does it actually contain? Her developers have two separate complaints, one about following team standards while coding and another about clearing review comments afterwards.

The Qodo Skills plugin, which links Claude Code to the Qodo platform, includes two core skills, and each one matches one of those complaints.

`get-qodo-rules` fetches the team's coding standards from the Qodo API and applies them during code generation, refactoring and review tasks.

`qodo-pr-resolver` pulls Qodo review comments from open pull requests and lets the developer fix the issues interactively or in batch mode.

Lucía can tell her team to use get-qodo-rules before writing or modifying code, and qodo-pr-resolver when on a branch that has an open pull request.